An expense-filing assistant quits halfway through its jobs. Whenever the agent needs something from the finance app, such as a manager's approval, the script exits. The developer traces it to one rule: stop listening as soon as the session reports that it is idle.

In Claude Managed Agents, the `session.status_idle` event carries a `stop_reason`. When `event.stop_reason.type` is `requires_action`, the session is waiting on the client, so the loop has to keep streaming. Break only for other stop reasons. In Python, a guard on the `match` case expresses this:

```python
with client.beta.sessions.events.stream(session.id) as stream:
    for event in stream:
        match event.type:
            case "agent.custom_tool_use":
                ...  # handle by evaluated_permission
            case "session.status_idle" if event.stop_reason.type != "requires_action":
                break
```

An idle event with `requires_action` fails the guard, and iteration continues.